**The three pieces of the Train the Trainer kit**

Claude Academy's AI Fluency for pK-12 Train the Trainer kit is made of three pieces, each ready to use:

- the deck, which holds the workshop slides
- the facilitator guide, which supports the person who leads the session
- the learner workbook, which goes to the participating teachers

Together they supply what is needed to run an AI Fluency session for pK-12 educators.